Nine tools make up the set exposed by one Claude marketplace connector for no-code apps. Four of them have "app" in the name: `create_app`, `edit_app`, `download_app_mobile_export` and `mcp_app_request`. The other five are `search`, `fetch`, `list_submissions`, `get_teams` and `send_feedback`. Together they are the tools listed for the Jotform App Builder connector.